A small team ships a changelog generator for mobile games. One engineer wrote a script that calls Claude through `ant`, the Claude API's command-line tool, and it runs well on his laptop after a browser sign-in. Now the team wants the script to run in CI on every release, and his first idea is to repeat the browser sign-in on the build machine.

That plan stretches `ant auth login` beyond its purpose. Interactive sign-in is meant for local development and for scripts run on your own machine. A build pipeline is a non-interactive workload, as are servers and containers, and for all of these the credential source to use is Workload Identity Federation.

So the engineer keeps `ant auth login` for writing and testing the script at his desk, and sets up Workload Identity Federation for the CI job.